An "incredibly exciting" next 12 months was one investment firm executive's forecast for AI in an interview dated September 17, 2026. In the same remarks he held that real work lasting hours on end had come within reach of the tools, data and models. He put the remaining constraint on people: "The limits are really just our own imagination," he said, adding that "it's up to us to continue to reimagine what is possible." The speaker was Charlie Flanagan, Chief AI Officer of Balyasny Asset Management (BAM), talking with Anthropic about his firm's use of Claude Fable 5.